Owen is building a live counter that appears beside the Claude Code spinner. His variable goes up in one function, while a different function puts the text on screen, and he needs the display to pick up each new number.

His project is a Claude Code mod, a plugin with event handlers called hooks (v2.1.287 or later). The mods API, passed to every hook as `$`, has a `$.ui` namespace, and `$.ui.invalidate('ui.render')` asks Claude Code to draw the interface again. Owen calls it right after incrementing the counter in his `tool.call` hook, which runs each time Claude is about to use a tool:

```javascript
let calls = 0

export function register(on) {
  on('tool.call', async ($, e, next) => {
    calls += 1
    $.ui.invalidate('ui.render')
    return next(e)
  })

  on('ui.render', { component: 'Spinner' }, async ($, e, next) => {
    return next({ ...e, props: { ...e.props, suffix: ' · tool calls: ' + calls + '…' } })
  })
}
```

The redraw makes the new count show after the spinner's word.